`forceRemoteSettingsRefresh: true`, which blocks Claude Code CLI startup until server-managed settings are freshly fetched and exits if the fetch fails, is honored from any admin-controlled managed source. The source doesn't have to be the highest-priority one. To make the block apply the first time a developer starts Claude Code, before any server-managed settings have arrived, set the key in an MDM profile or the managed settings file:

```json managed-settings.json
{
  "forceRemoteSettingsRefresh": true
}
```